**We set a Required organization list for Claude Desktop on 3P, yet someone from an unlisted org signed in with Claude Console and it worked. Why wasn't that blocked?**

The list alone doesn't block it. While the MDM-profile key `enforceConsoleSignInOrgList` is off or unset, a sign-in from an unlisted organization still works, and Claude Desktop writes a configuration warning to main.log. Once the key is on, chats, tasks and Code do not start on such a sign-in. The app then also renews the saved sign-in with Anthropic at every launch, and no session starts if the renewal fails. This applies where the profile sets `forceLoginOrgUUID` and uses Claude Console sign-in with the Anthropic (Claude API) provider. Update all devices and list your Claude Console organization's ID first.